Anthropic's Model Safety Bug Bounty Program, which seeks universal biological jailbreaks of the Constitutional Classifiers system, admits participants by application. Anthropic reviews applications on a rolling basis. An applicant who is accepted receives an invite via HackerOne, the platform on which the Program runs. Anyone who does not yet have a HackerOne account should create one before applying, so that Anthropic can send the invite directly on the platform.